For a quick check before or while debugging a React Native app built on Zoom Video SDK, a 5-minute preflight and debugging checklist is available in a file named `RUNBOOK.md`. Separate troubleshooting pages cover common issues, version drift, and deprecated items and contradictions. All four documents are included in zoom-video-sdk-react-native, a skill of the partner-built Zoom plugin in anthropics/knowledge-work-plugins.